A retired music teacher is starting to offer piano lessons from home and has no website yet. She can explain her plans in a few sentences and wonders whether that is enough to get a site made.

The B12 plugin in the Claude marketplace includes Website Generator, a skill identified as `website-generator`, which uses AI to create a B12 website from a brief description. The description is required, and the user must provide it. It covers the user's project or business, so the teacher would write a short account of her lessons and her goals and supply that.

According to the B12 listing, the skill creates "a professional, engaging, and user-friendly website in seconds using AI." That wording on quality and speed is the listing's own claim about the skill.